An agent working through a library's record list needs to move several rows down. It ends up only one row lower and edits the wrong entry, and nothing in the logs looks like an error.

The keyboard handler is the place to look. In the `computer_toolset_20260801` toolset for Claude's computer use tool, the `key` member accepts an optional `repeat` count from 1 to 100. A handler carried over from `computer_20251124` or `computer_20250124` that ignores fields it doesn't recognize will press the key just once, whatever count Claude sent.

The fix is to make the `key` handler honor `repeat`: read the value from the `tool_use` block's `input` and, when it is present, press the key that many times. A call with `"repeat": 5` should produce five presses. Supporting this field is one of the changes to make together when migrating to the toolset.